Every Friday, Hana assembles a customer newsletter with an AI agent, and every Friday she retypes the same background about her audience and fixes the same habits in the draft. She would like the agent to start next week already knowing all of it.

The fix is to capture the work as an Agent Skill, reusable instructions stored in a `SKILL.md` file, and one good way to create it is extraction from a hands-on task. Hana completes a real newsletter in conversation with the agent. Along the way she supplies context, corrects the agent when it goes wrong, and states her preferences. When the issue is done, she extracts the reusable pattern from that session into the skill. Because the skill comes from a task she actually finished, it reflects her expertise and not the generic procedures an LLM produces from training knowledge alone.